**Reference: Log Entries and Evidentiary Gaps in the Internal-Investigation Skill**

The internal-investigation skill of the employment-legal plugin (Anthropic's claude-for-legal GitHub repository) uses two record shapes: one for what has been found and one for what is missing.

**Log entry.** Each surfaced item, meaning one judged potentially significant, is appended to `log.yaml`:

```yaml
- entry_id: [auto-increment]
  entry_type: [interview / document / attorney-note / gap]
  date_of_event: "[date the event occurred — not when logged]"
  date_logged: "[ISO datetime]"
  source: "[witness name/role, or document filename/description]"
  source_type: [complainant / respondent / witness / document / attorney-note]
  issues: ["[which investigation issue(s) this entry relates to]"]
  significance: [high / medium / background]
  summary: "[what this entry adds to the record — 2-5 sentences]"
  quote: "[verbatim quote if significant — otherwise empty]"
  contradicts_entry: [entry_id or null]
  corroborates_entry: [entry_id or null]
  credibility_note: ""
  pull_criterion: "[which criterion triggered — for documents]"
  privilege: attorney-work-product
```

The two dates serve different purposes, since `date_of_event` records when the thing happened and `date_logged` records when it entered the log. The `pull_criterion` field applies to documents and names the screening test that caused the document to be surfaced. The `privilege` label states intended protection, and the skill warns that marking does not create privilege.

**Gap record.** An evidentiary gap has its own fields:

```yaml
- gap_id: [auto-increment]
  description: "[what document/source should exist but hasn't been found]"
  identified_from: "[which log entry or account raised this]"
  source_to_obtain: "[where to get it]"
  priority: [high / medium / low]
  status: open
```

The scales differ: an entry's significance runs high, medium, background, while a gap's priority runs high, medium, low.

**When a gap is the right record.** If earlier accounts mentioned a type of document that has not yet turned up in the document set, Claude is told to log a gap and not a surfaced document. The skill's example is a meeting mentioned in an interview when no calendar invite has been reviewed.